A network engineer at a publishing house reviews outbound connections and is puzzled. Claude Code was locked to the company's LLM gateway, the service that relays model requests, yet some laptops still contact Anthropic directly. She wonders whether the lock failed.

It may be working as designed. Setting `allowedProviders` to `["customEndpoint"]` with the gateway's `ANTHROPIC_BASE_URL` in the managed settings file (Claude Code v2.1.285 or later) governs a local session's model requests. Other traffic can still go straight to Anthropic, for example:

- Cloud sessions, if a developer has a claude.ai login.
- Voice dictation audio, if a developer has a claude.ai login and no gateway credential.
- Version checks and telemetry, unless nonessential traffic is turned off.

She can check which developers have a claude.ai login, which of them lack a gateway credential, and whether nonessential traffic has been turned off.